**The `url` source type in `claude plugin marketplace add`**

`url` is the source type Claude Code falls back to when `claude plugin marketplace add` gets an `http://` or `https://` URL that matches none of its recognized git forms, such as a URL ending in `.git`. Claude Code fetches that address as a `marketplace.json` file and doesn't clone it. A self-hosted git host written without `.git` lands in this category as well. Append `.git` when you want the repository at that address cloned:

```bash
claude plugin marketplace add https://example.com/repo.git
```